**Shell commands embedded in skills and commands**

Claude Code can run a shell command written into a plugin's skill or command before it sends that text to Claude. A complete command need not be present in the file: text that becomes one through an argument or a plugin option is treated the same way. When either form appears beneath the frontmatter, the plugin version satisfies a condition for `privileged`, one of the values that the Plugins API for Claude Enterprise organizations reports in a version's `reach` field.